Teachers liked the fraction worksheets from the first release of a math-practice generator, and the developer wants to run that original agent setup again for comparison. Her code passes the agent's ID as a string, and every run uses the newest setup. In Claude Managed Agents (beta), agents are versioned resources, and a plain string ID creates the session (an agent instance within an environment) with the latest agent version. Selecting a particular version takes an object in place of the string. In Python:

```python
pinned_session = client.beta.sessions.create(
    agent={"type": "agent", "id": agent.id, "version": 1},
    environment_id=environment.id,
)
```

That session is pinned to version 1. Her everyday code can keep `agent=agent.id` wherever the latest version is the one she wants, and only the comparison run needs the object form.